Swapping the stand-in tools of Anthropic's async tool loop tutorial for real ones changes what flows back to Claude through the Messages API. A genuine log may carry outside text that the developer doesn't control, which the guidance "Treat tool output as untrusted" covers. Each output, errors included, should restate what identifies the work, just as the tutorial's `run_tests` leads with the name of its package. And where a tool does something risky, a payment or a deploy for instance, the guidance that applies is "Handle async tool output safely".